**Can we limit Claude Code cloud sessions to certain people on our Enterprise plan, or is it all-or-nothing?**

It isn't all-or-nothing. Anthropic's claude.com changelog announced that custom roles in Claude Enterprise now cover both Claude Code cloud sessions and Remote Control. A custom role is a role your organization defines with its own set of permissions, and these two features are now among the permissions a role can carry. That means Owners can control access to cloud sessions and to Remote Control by role, giving them to people in some roles and not others. The changelog lists the change for the Enterprise account type and addresses it to IT and admins.